**Does the review see only the transcript?**

*Deleting files is normal for one of my agents and alarming for another. I'm curious how risk detection on self-hosted Claude Managed Agents gets any context.*

The transcript isn't sent by itself. For each new or changed session, your server sends Claude both the session and the agent's setup. The review, a call to Claude Haiku 5.5, compares what the agent did in the transcript with its configuration, such as its instructions, its allowed tools, and its MCP servers.

Claude then returns findings to your server, and the server gives your team the results and alerts. This comparison isn't perfect: Claude can flag a session by mistake or miss something risky.